A cheese shop's pairing assistant was set up a second time, in another Azure region, by copying its code and creating a fresh Foundry resource. The original works. The copy gets `Deployment not found` on every call to Claude Sonnet 5.6 in Microsoft Foundry.

This error and its sibling, `Model not found`, call for three checks:

1. **Was the model deployed?** Confirm that Claude Sonnet 5.6 has really been deployed for the copy to use.
2. **Is `model` the deployment name?** The default is the model ID, here `claude-sonnet-5-6`, but a custom name chosen in the Foundry portal takes its place. C# and Go spell the field `Model`.
3. **Is it available in the region?** Check that the Azure region in use offers the model or deployment.

Because the resource and the region are both new, checks one and three matter most here.